**Making a metric checkable**

Someone can check "payroll expense divided by net revenue", since the phrase states both the numerator and the denominator. The bare label "labor percent" gives them nothing to check and means nothing alone. That contrast is the reasoning behind a spec rule in the report-builder skill, part of Anthropic's Small Business plugin, under which every formula in a saved report definition is written out and never left implied.